**Hiding third-party plugin and skill names in Claude Code telemetry**

Third-party plugin and skill names can turn up in the `plugin.name` and `skill.name` attributes that Claude Code exports over OpenTelemetry, even when nobody has enabled tool-parameter logging. They can appear because the controlling variable hasn't been given a value. Keeping them out takes an explicit zero in `OTEL_LOG_TOOL_DETAILS`, the same variable that logs tool parameters when set to `1`.

```bash
export CLAUDE_CODE_ENABLE_TELEMETRY=1
export OTEL_LOG_TOOL_DETAILS=0
```